A new credential has arrived through the secrets manager at a satellite imagery startup. The developer behind its tasking assistant wants it in Kubernetes under a fresh name, leaving the current one untouched.

For a Helm install of a Claude Enterprise MCP tunnel where you create the connect token's Secret yourself, this command prompts for the token and creates a new Secret:

```bash
(
  printf 'Connect token: '; read -rs TOKEN; echo
  [ -n "$TOKEN" ] && printf %s "$TOKEN" |
    kubectl -n mcp-tunnel create secret generic "tunnel-connect-$(date +%Y%m%d%H%M)" \
      --from-file=connect-token=/dev/stdin
)
```

The Secret's name ends in a timestamp, and the token is stored under the key `connect-token`. `kubectl` prints the name, which is the value to set in `tunnel.connectTokenSecret` after recording the old one. Replace `mcp-tunnel` if your install has another name. If a secrets tool writes the token, keep the existing Secret instead.